`summary.stop_reason == "compaction"` is the Python test that confirms a Claude API on-demand compaction request (beta `compact-2026-09-04`) produced a summary. Run it before looking for the `compaction` block. A summary exists only if the summarization call ended normally, wrote text and called no tool. In any other outcome the status is still 200, `content` is empty, and `stop_reason` holds the value that the summarization call ended with.

```python
if summary.stop_reason == "compaction":
    history = [{"role": "assistant", "content": summary.content}]
```